**My Python worker thread finished the compaction call, so I splice the result straight into history, yes?**

Only after looking at `stop_reason`. In background compaction (beta, header `compact-2026-09-04`), a finished request isn't necessarily a successful one. The test is identical to the one in the regular compaction loop: the value `"compaction"` means the response holds a compaction block, the summary that replaces the messages you sent. Any other value means no summary was produced, and the history stays exactly as it was.

```python
def swap_in(history, summary, sent):
    if summary.stop_reason == "compaction":
        history[:sent] = [{"role": "assistant", "content": summary.content}]
```

Here `sent` is the number of messages the compaction request held, so turns added afterward remain behind the block.